**Reviewing Claude A's draft of an Agent Skill**

Claude A, the Claude instance that helps author an Agent Skill, produces a draft that the developer then reviews in two ways. The conciseness review checks for unnecessary explanations and has them removed, with a request such as "Remove the explanation about what win rate means - Claude already knows that." The information architecture review asks Claude A to organize the content more effectively. Moving a table schema into a separate reference file is one example, useful when more tables might be added later.